A refusal from Anthropic is possible when a platform sends traffic under a user profile that isn't approved, as happens with the unmarked profile of a customer who doesn't get Enterprise Frontier Safeguards (EFS). Routing through the workspace without EFS doesn't remove that risk if Access Transparency is on, whether for that one workspace or organization-wide. Platforms with Access Transparency on at either level should hold these requests until they've asked their Anthropic account team how such customers should be served.